A thinking block that no longer matches the conversation before it keeps failing each time a later Claude API request replays it. On models with preserved thinking, where every block's `signature` is checked against earlier context, one stale block therefore produces a fresh report on response after response. Those reports are the `input_transformations` entries returned when `drop_block` is set. Summing them per request repeats the same failure many times, so the meaningful metric is the number of newly dropped thinking blocks in each conversation.